**Q: As a quality engineer, what sanity checks should I expect Claude for Manufacturing to run on our NCRs?**

The data-consolidate skill in Claude for Manufacturing runs two integrity checks specific to the `ncrs` tab, which holds nonconformance records. Both compare the NCR with the production work order it cites.

`ncr_part_differs` fires when the part on the NCR is not the part that the ERP holds for that production work order. Both parts are shown, and the NCR's part label is not trusted for same-part history.

`ncr_dated_before_wo` fires when the NCR is dated before the first output recorded for the cited work order. Both dates are shown, and the NCR is not used to date the defect. Neither problem is corrected silently.